**Q: I don't have an MCP integration. Doesn't that make Anthropic's skills-building guide irrelevant to me?**

No. Anthropic says "A complete guide to building skills for Claude," published January 29, 2026, is relevant to two kinds of builders. One kind makes standalone skills, meaning skills that work with Claude's built-in capabilities. The other kind uses skills to enhance an MCP integration. Without an integration you fall into the first group, and the guide's advice on teaching Claude a workflow through a skill still applies to you. The guide does include a dedicated section on MCP + Skills, which Anthropic describes as being there "for those who want it."